**An email in the group that the roster does not justify**

Stale entries in a Claude Enterprise group surface when member emails are compared with the roster kept in your identity provider. Collect those emails from every page of the Admin API's `GET /v1/organizations/rbac_groups/{rbac_group_id}/members`. What happens to an unwanted entry depends on the group. If it is a `scim` group, provisioned by the identity provider, fix the membership there. Otherwise send `DELETE /v1/organizations/rbac_groups/{rbac_group_id}/members/{user_id}` with a key that has the `write:rbac_groups` scope.